After leaving a project, a designer no longer needs his Claude-made ticket viewer reading from a connected app. Custom widgets in Claude for iOS (beta on Pro, Max, and Ultra) let him take back access to a connected app or to Claude.

He opens the widget in Artifacts, taps "···," then "Permissions," and turns off the switch. For a connected app he also taps "Pause widget and delete data," and the widget loses its saved data. On the web, he opens the menu on the widget's title, then "Details," then "Permissions."

The widget stops at once on the device he is using. On other devices it stops the next time it tries to use the app or Claude, or when he opens the Claude app. It then says "Update in Claude."